**Email to the network team: the certificate we need for the MCP tunnel build**

Hello,

We are preparing a new MCP tunnel for Claude Enterprise. Its connections to Anthropic will pass through your HTTP forward proxy, which intercepts TLS, and any tunnel image whose connections are inspected has to trust the proxy's certificate authority (CA).

Please send your copy of the proxy's root CA certificate in PEM format. The file should hold that one certificate: leave out the private key, and don't bundle any other CA with it. We will save it as `forward-proxy-ca.crt` in an empty directory and create a Dockerfile beside it.

You asked what happens to the file. This is the whole Dockerfile, which layers the certificate onto a published image, placing it in `/etc/ssl/certs/` with mode 644:

```dockerfile
# check=skip=InvalidDefaultArgInFrom
ARG IMAGE
FROM ${IMAGE}
COPY --chmod=644 forward-proxy-ca.crt /etc/ssl/certs/forward-proxy-ca.crt
```

We then run `docker build` and `docker push` for each image that needs the CA. The sample commands use `--platform linux/amd64`, which we change to the platform of our nodes, and `registry.example.corp`, which becomes our own registry. Each build gets a fresh tag that we pick, for example `<chart-version>-1`, so if you ever send a replacement certificate, the rebuild will carry a different tag.

Nothing is deployed yet. We haven't written the install's own files, which are `values.yaml` for Helm, or `docker-compose.yaml` and `.env` for Docker Compose. After pushing, we will only write down the repository and digest of each image, and we won't edit any deployment files at the pinning step.

Thanks,
Platform team